**`rbac_group_id` and `anthropic-version` in Delete RBAC Group**

`rbac_group_id` is the single path parameter of the Claude API's Delete RBAC Group endpoint. It is a string holding the ID of the RBAC Group to delete, and it fills the last segment of the URL:

```
DELETE /v1/organizations/rbac_groups/{rbac_group_id}
```

The endpoint also accepts a header named `anthropic-version`, which is an optional string. Delete RBAC Group, like the rest of the RBAC Groups API, is available only to Claude Enterprise organizations.